**Q: Storage window, Code sessions: what gets removed, and why are some of my sessions missing from the list?**

In Claude Desktop on third-party (3P), the **Storage** window lets you select Code sessions in a list, and the app removes their Git worktrees, including files that Git ignores. The sessions and their conversations stay.

The list leaves out worktrees that the app can't safely remove and those of sessions that are running or open. Pinned sessions are also excluded from what the window frees up. If a selected worktree has uncommitted changes, the app asks you to confirm, and then those changes are lost. You can't undo the removal. Before Claude Desktop 6.28899.2, the window could also delete inactive Code sessions and their conversations.